An unsubscribe rate below 0.5% is the one benchmark that onboarding and lead nurture sequences share; their other expected figures differ widely. Onboarding emails are expected to see 50-70% opens against 20-30% for lead nurture, 10-20% click-through against 3-7%, and 15-30% conversion against 2-5%. These ranges are the target-setting benchmarks in the email-sequence skill of Anthropic's Marketing plugin (anthropics/knowledge-work-plugins), which has Claude adapt them if industry or audience details are known.